Fresh identity credentials are exported, the installer container has been run again, and yet the secret on a marina's VM will not rotate. The engineer, who maintains the berth-reservation server that Claude calls, considers adding a flag to the shell command to force it.

What blocks him is a version number. In a Docker Compose deployment of MCP tunnels for Claude Platform (research preview) with programmatic access, the setup binary refuses to rotate the tunnel token while `--token-version` holds the same value as before. The integer has to go up, for instance from `--token-version=1` to `--token-version=2`.

The place to change it is the `setup` service's command in `docker-compose.yaml`, not the command line. Editing the file makes the new value persist for future runs of the setup component. After saving it, with the Workload Identity Federation variables set:

```bash
docker compose run --rm setup
export TUNNEL_TOKEN=$(sudo cat data/tunnel-token)
docker compose up -d cloudflared
```